**When an agent deployment needs kernel-level isolation**

If the threat model for a Claude Code or Agent SDK deployment can't tolerate an escape through a kernel vulnerability, the options to use are gVisor or a separate VM. The concern arises whenever isolated processes run on the same kernel as the host, because a flaw in that kernel could theoretically open a way out. For other threat models the same-host kernel is acceptable. This limitation applies to sandbox-runtime, whose sandboxed processes, unlike those in a VM, use the host's kernel.